To skip building a login step, the developer of a school lunch ordering system plans a shortcut. The MCP server, which lets Claude place and cancel orders through tool calls, will trust any request whose address belongs to Anthropic.

The addresses in question are Anthropic's outbound IP ranges, the ones Anthropic connects from:

```text
160.79.104.0/21
153.61.208.0/20
```

These ranges are shared by every Anthropic customer. A request arriving from them proves that it came through Anthropic, and it says nothing about which customer sent it. Under the shortcut, the lunch system could not tell its own traffic from another customer's request to cancel an order. The developer can keep the two ranges in the allowlist as one filter, but the server needs another form of access control as well.